Felix pastes each test sentence into his prompt by hand before sending it to Claude, and it is hard to see where the instructions stop and the test data begins.

The Claude Cookbook recipe "Building evals" (March 3, 2024) automates this step with a template function in Python. It inserts the variable input into an f-string between XML tags and returns a messages list holding one user message:

```python
def build_input_prompt(animal_statement):
    user_content = f"""You will be provided a statement about an animal and your job is to determine how many legs that animal has.
Here is the animal statment.
<animal_statement>{animal_statement}</animal_statement>
How many legs does the animal have? Return just the number of legs as an integer and nothing else."""
    messages = [{"role": "user", "content": user_content}]
    return messages
```

The recipe calls this function once per test question and passes the result as `messages` to `client.messages.create` in the Anthropic Python SDK, with the model `claude-opus-4-8`. Felix can swap in his own variable name, tag and instructions.